Before turning on stricter validation, the maintainer of a tax-preparation helper wants to know whether its middleware ever reorders tools or touches earlier turns. Reading every code path by hand hasn't settled the question.

Live traffic can answer it. On September 14, 2026, under the `thinking-binding-controls-2026-08-01` beta header, `input_transformations` gained a second entry type, `thinking_mismatch_allowed`. Such an entry names a thinking block that failed the prefix check yet reached the model unchanged, because the API didn't enforce the check on that request.

The sequence is:

1. Send the `thinking-binding-controls-2026-08-01` header.
2. Log each `thinking_mismatch_allowed` entry in `input_transformations`.
3. Use those entries to find edits to `system`, `tools`, or earlier messages, and fix them.
4. Enforce the check with `prefix_mismatch_behavior`.